**New rules at turn 30, with `system` and `tools` left alone**

Rewriting the `system` or `tools` field during a Claude Fable 5.1 session alters what precedes existing thinking blocks, which fails the Claude API's prefix check. To update instructions or tools, append a mid-conversation system message. A note meant for one turn only has its own mechanism: the turn-scoped system message, in beta under the header `mid-conversation-system-clear-at-2026-08-21`. Append a new copy each turn and keep old copies in place, because the API clears them.

```json
{"role": "system", "content": "Run the tests before replying.", "clear_at": "next_user_message"}
```